A report paragraph is one of the follow-ups Claude can produce after charting an uploaded CSV in the Claude app, on web or desktop at claude.ai. Claude writes it based on what the chart showed, including where to hedge, and the user edits from that draft. An example request for survey data: "Write the paragraph about attendance and GPA for my report, based on what the chart shows. Flag where I should hedge."